Aisha, a QA engineer, is tracking down why Claude's room booking tools misbehave on her machine. She prints the key that the program received and sees the characters `${ROOMS_API_KEY}` where a real key should be.

This is how Claude Code handles an unset variable. Her team's MCP server, the program that supplies the booking tools, is listed in the shared `.mcp.json` file with this field:

```json
"env": { "ROOMS_API_KEY": "${ROOMS_API_KEY}" }
```

When a session starts, Claude Code replaces `${ROOMS_API_KEY}` with the value of the environment variable `ROOMS_API_KEY`. If that variable isn't set, the MCP server gets the literal text `${ROOMS_API_KEY}` in place of an API key. Aisha never set it, so she exits Claude Code, sets the variable to her personal key, and starts a new session:

```bash
export ROOMS_API_KEY=YOUR_KEY
claude
```